`Get*` and `List*` are IAM wildcards that appear in three managed policies on Claude Platform on AWS: `AnthropicReadOnlyAccess`, `AnthropicInferenceAccess` and `AnthropicLimitedAccess`. With them, a principal can read every API resource apart from those under Safety Cases. That reach includes all content in every workspace, namely file contents, skill contents, batch results, session conversation history and memory store contents. Narrowing it means replacing the managed policy with a custom policy that lists only the actions the principal needs.